`client.messages.count_tokens(**params)` is the token-counting method on the Messages resource of the Anthropic Python SDK. It accepts keyword parameters, issues a POST request to `/v1/messages/count_tokens`, and returns a `MessageTokensCount`. Both the endpoint and the return type differ from those of `client.messages.create`, which posts to `/v1/messages` and returns a `Message`.

```python
count = client.messages.count_tokens(**params)  # -> MessageTokensCount
```